**Scope and precedence of `claudeMd` in Claude Code**

The `claudeMd` key, which carries organization instructions inside Claude Code's `managed-settings.json`, has machine-wide scope. Its content applies to all users on the machine and in any repository. Its precedence equals that of a managed CLAUDE.md file, the separately deployed form of the same instructions, so it loads before user CLAUDE.md and before project CLAUDE.md. The key counts only when it appears in managed or policy settings. Guidance for one repository belongs in a committed project CLAUDE.md.